**Empty stage lists and missing descriptions**

Two empty values are normal when a workflow run, an execution of an agent-written multi-agent program, starts in the Claude Managed Agents beta. The `phases` list always exists but may have no entries; any entry has `id`, `name` and `description`. A run or phase with no description given has `null` there (Go `""`, Java `Optional.empty()`, Ruby `nil`, Python and Rust `None`). Either way, track the run as open, display its `name`, and gauge progress by `phases`. All of this data arrives in `workflow_run.created`.